**Checking which skill version an apply just published**

Editing even one file of a skill and running `terraform apply` with the Anthropic Terraform provider publishes a new version of that skill. Agents that name the skill in `skills` and leave out `version` use whichever version is latest, so they get the edit. The newest version is shown by `latest_version_id` on the `anthropic_skill` resource, for example `anthropic_skill.brand_kit.latest_version_id` for a resource labeled `brand_kit`.